**Quick sanity check before I build: is there a separate file check flow for organizations on zero data retention, or with their own keys?**

There isn't. File checks, a beta feature that lets a Claude Enterprise organization's AI security server allow or deny covered claude.ai uploads, work the same way with zero data retention and with customer-managed keys as without them. Your server receives the same kind of request, called a file frame, and answers `allow` or `deny`.

Eligibility is a separate question from those two options. Some organizations, such as those on a HIPAA-ready Enterprise plan, can't use file checks at all.